Hana teaches an evening programming class and switches constantly between her slides, her example files and her conversation with Claude. She remembers that clicking the shortcut in VS Code to get back to the conversation left her with another blank tab, and by the end of a lesson she had several to close.

Claude Code 2.1.336 changed this in the VS Code extension. The Claude button and the status bar item now go back to the last session tab instead of opening another empty tab. When Hana is in an example file and clicks either one, she returns to the conversation she was having.

Starting fresh is still possible. The button behaves differently depending on where she is: pressed on a Claude tab, it starts a new session. To begin a clean chat for the next exercise, she goes to a Claude tab and presses the button there.